**Range of tasks in Breezy HR MCP**

*Question:* A colleague told me the Breezy HR MCP plugin for Claude is basically a lookup tool, so you can see candidates and that's it. Is she right?

*Answer:* She has described only part of it. Viewing candidate and position data is one thing that the Breezy HR MCP integration supports, but its Claude marketplace listing describes a wide range of tasks that also takes in emailing candidates and analyzing hiring pipelines and workflows. You carry out these tasks in natural language, by telling Claude what you want in conversation. Behind this is the Breezy MCP server, which connects Claude directly to your Breezy Hire instance so that position and candidate data can be acted on as well as viewed.